An indie studio uses Claude to write tavern-keeper dialogue for its fantasy game. The narrative lead picked twenty test scenes because twenty is what she can read over lunch. The studio also intends to revise the prompt repeatedly, keeping each version that scores better.

That loop is called hill-climbing, and it changes how the eval (the scenes, the runner and the grading) should be sized. When hill-climbing is already planned, the input set has to be sized against the change the team hopes to detect, in addition to what a person can review.

A pass-rate has a noise floor of about `1/sqrt(n·reps)`, where `n` is the number of cases and `reps` is the repetitions per case. Twenty scenes run once give roughly ±22 points. If the studio cares about a ten-point gain, it needs more scenes, more repetitions, or both, decided before the first round.